A quality manager can compare a shift boundary rule with their own knowledge of the plant once it is written where they can see it. So that this check is possible, Claude is told to put the rule, which assigns a shift crossing midnight to one production day, in the evidence appendix. The instruction is given by `root-cause-capa`, a skill of the Claude for Manufacturing plugin.